Max Junestrand, co-founder and CEO of the legal AI company Legora, is making a strategic bet that every new model release "raises the tide" significantly. Anthropic's Problem Solvers page sets this against a legal industry where earlier technology changes brought only incremental ways of working. Junestrand said: "We're thinking a lot about how to build the boats on top of that rising tide so that our system gets better with every new model released."